**New to this, sorry! What do I type to get the Deploy on AWS plugin going, and do I need anything set up beforehand?**

Ordinary language is enough. Deploy on AWS, from the Claude plugin marketplace, has a deploy skill that is triggered by natural language prompts. Examples include:

- "deploy to AWS"
- "host on AWS"
- "estimate AWS cost"
- "generate infrastructure"

As the last two show, prompts about cost or infrastructure trigger the skill as well as prompts about deploying. There is a prerequisite: the plugin requires the AWS CLI, the command-line interface for AWS, with credentials configured. Set that up before you start.